# Drafting the help article for your "Link your Claude organization" button

Your customers will look to you, not to Anthropic, to explain this button. With Linked billing, the beta Claude Platform OAuth feature that lets customers pay for your product's Claude usage from their own Claude organization, Anthropic supplies only the approval page and the Linked platforms page in the customer's Claude Console. A useful article covers four points.

**Who can link.** Sample wording: "Your Claude organization must pay Anthropic directly for API usage, with prepaid credits or invoiced billing. A Claude subscription alone, with no Claude API access of your own, can't be linked. Organizations billed through a cloud marketplace can't be billed this way."

**Whose funds are used.** When your app bills a customer, what can pay is determined by the customer's organization, not yours. The reverse holds when another company's app bills you: then your organization's account is the one that counts. Tell readers that credit bought in the Claude Console can pay, that invoiced organizations are invoiced, and that some promotional credits can't pay.

**What you will charge.** Sample wording: "We bill you only for Claude usage that you and your users cause in our product." Make sure that your back end honors this. Your tests, your evaluations, and your work for other customers must never be billed to the reader, and the Claude API has no way to verify it for you.

**How to reach you.** Give a contact route. You support customers on everything about the app, the billed Claude usage included.

Before publishing, reread the Linked Billing Beta Terms, which you accepted when you created the app and which set out how customers are charged.